Solutions for delivering agent skills through the Model Context Protocol (MCP) reach beyond the protocol spec into the registry schema, the SDK implementations, and the way clients behave. Because of that spread, the work yields reference implementations and coordination artifacts alongside specification extensions. The body that produces all three is the Skills Over MCP Working Group.